A junior web developer, Keisha, has her app running at `http://localhost:3000` and asks Claude Code to check what the home page returns. Claude calls WebFetch, its tool for fetching URLs, and gets this:

```text
WebFetch cannot fetch localhost or other hostnames without a dot. To reach a local server, use Bash with curl instead.
```

Keisha checks her server logs and finds no incoming request. That is expected, since WebFetch turns down any URL whose hostname contains no dot before it makes a request. The rule catches `localhost`, and it equally catches a bare intranet name such as `http://wiki/`. The refusal says nothing about whether her dev server works. The message steers Claude toward running `curl` through the Bash tool, which can reach local servers, so Keisha usually doesn't need to do anything.